Priya maintains a small internal tool that lets an agent tidy up her team's data notebooks and scripts. Before every run she copies the whole project folder to a backup directory, and she has started losing track of which copy belongs to which run.

File checkpointing in the Claude Agent SDK replaces that routine for edits made through the agent's file tools. Once it is enabled, the SDK backs up each file before modifying it through the Write, Edit, or NotebookEdit tool, and it tracks those modifications during the agent session. Priya's app can then rewind the files to any previous state by calling `rewind_files()` in Python or `rewindFiles()` in TypeScript.

She turns it on with `enable_file_checkpointing=True` (Python) or `enableFileCheckpointing: true` (TypeScript). Tracking covers those three tools, so a file changed only by a Bash command is not restored.